**`permissions.blockWritesOutsideWorkingDirectories` and Claude Code's worktree tools**

`permissions.blockWritesOutsideWorkingDirectories` is a Claude Code settings key that affects the two worktree tools, `EnterWorktree` and `ExitWorktree`. Once the key is on, Claude Code removes both tools or refuses calls to them. Git worktrees, the separate working directories that isolate a session's edits, remain usable in interactive sessions. Start the session in a worktree from the command line:

```bash
claude --worktree
```